Where does a running job go to get proof of who it is? A developer of a subway-delay notifier has granted `id-token: write` in GitHub Actions and now needs the signed token on disk before calling the Claude API.

The runner supplies two environment variables inside the job. `ACTIONS_ID_TOKEN_REQUEST_URL` is the address to call, and `ACTIONS_ID_TOKEN_REQUEST_TOKEN` is sent as the bearer credential. The chosen audience goes on as a query parameter. The response holds a JSON Web Token (JWT) in its `value` field, which `jq -r .value` extracts:

```yaml
- name: Fetch GitHub OIDC token
  run: |
    curl -sS -H "Authorization: Bearer $ACTIONS_ID_TOKEN_REQUEST_TOKEN" \
      "$ACTIONS_ID_TOKEN_REQUEST_URL&audience=https://api.anthropic.com" \
      | jq -r .value > /tmp/gha-jwt
```

The JWT in `/tmp/gha-jwt` is what Workload Identity Federation (WIF) on Claude Platform exchanges for a short-lived Anthropic access token.